"Evaluate snapshots, not conversations" is the eval advice in Anthropic's "A guide to the anatomy of effective commerce agents" (September 2, 2026). The model's API is stateless, so output is a function of the system prompt, the tools, and the messages array, and any conversation state can be built directly. An eval case is made by constructing the test state, appending the test user message, and letting the agent run. The guide says to grade the final state and rendered response, including the arguments of the last write, and in most cases recommends against grading the path taken, calling such tests brittle and restricting.